ITPM and OTPM are accounted for at different moments on the Claude API. ITPM, the input tokens per minute limit, is estimated at the beginning of each request, and the estimate is adjusted during the request to match the input tokens actually used. OTPM, the output tokens per minute limit, applies in real time and counts only tokens that the model generates. As a result, raising `max_tokens` (`maxTokens` in Java and PHP, `MaxTokens` in C# and Go) has no rate limit downside.